A webhook tells your system about activity in Claude Managed Agents. When an event happens in one of your Managed Agents resources, a notification is sent to an endpoint that you provide, and that endpoint is an HTTPS one. A change in a session's status is one example of an event that can produce such a notification.